**Only seeing total tokens per request. Any per-step breakdown?**

Use `usage.iterations` in the beta Messages API (`POST /v1/messages`) response. It breaks token usage down by iteration, with one entry per sampling iteration, and each entry has its own input and output token counts plus cache statistics. The whole field can be null.

Switch on each entry's `type` to know what it describes:

- `message`: a model sampling iteration.
- `compaction`: the server-side request that summarizes a context being closed.
- `advisor_message`: an advisor sub-inference.
- `fallback_message`: the fallback-model attempt that served the response.

Because the four kinds mean different things, filter by `type` before drawing conclusions from the numbers.